Reach is the test for a new repository entry in a Bundle: Claude's GitHub App must reach what the entry names, inside a GitHub organization that is connected in claude.ai. An added entry that fails this test makes the Claude Tag API, a beta for Claude Enterprise organizations only, reject the request with status `400`. The offending entries are returned in `error.details.repositories`, ready to compare with the App's installation and the claude.ai connection. The error code is `repository_not_available`.